The scientific-problem-selection skill in the bio-research plugin of Anthropic's anthropics/knowledge-work-plugins repository keeps its detailed guidance in a `references/` folder, and its `SKILL.md` points to files there from its workflows. The files it names include these seven:

```
references/01-intuition-pumps.md
references/02-risk-assessment.md
references/03-optimization-function.md
references/04-parameter-strategy.md
references/05-decision-tree.md
references/06-adversity-planning.md
references/07-problem-inversion.md
```

Their numbers match Skills 1 through 7, the first seven modules of the skill's framework.